**Pre-submission checklist for requests going into a Claude message batch (Go)**

Run through these four checks before calling `client.Messages.Batches.New` in the Go SDK. They apply to the Message Batches API, which runs many Claude Messages API requests asynchronously as one job.

1. **Keep the features the job relies on.** Most of what the Messages API offers carries over, so a request that sends images for vision, defines tools or uses caching can usually go in as it is.
2. **Strip the four disallowed settings.** A batched request must leave `stream`, `speed` and `fallbacks` unset, and its `max_tokens` cannot be 0.
3. **Look for async tools.** Tools are permitted in general, but async tools are the exception. Remove the wait tool, and make sure no `tool_result` carries a `status`.
4. **Confirm the Go type.** Each element of `Requests` is an `anthropic.MessageBatchNewParamsRequest`, made of a `CustomID` and a `Params`. The value in `Params` has to be an `anthropic.MessageBatchNewParamsRequestParams`. It shares most fields with `anthropic.MessageNewParams`, yet the two are separate types and one cannot stand in for the other.

A request that passes all four checks:

```go
req := anthropic.MessageBatchNewParamsRequest{
    CustomID: "recipe-0417",
    Params: anthropic.MessageBatchNewParamsRequestParams{
        Model:     "claude-opus-5-6",
        MaxTokens: 16000,
        Messages: []anthropic.MessageParam{
            anthropic.NewUserMessage(anthropic.NewTextBlock("List the ingredients of a classic ratatouille")),
        },
    },
}

batch, err := client.Messages.Batches.New(ctx, anthropic.MessageBatchNewParams{
    Requests: []anthropic.MessageBatchNewParamsRequest{req},
})
if err != nil {
    log.Fatal(err)
}
fmt.Println(batch.ID, batch.ProcessingStatus)
```